A vendor of IT-automation software is drawing up a feature matrix for its Claude connector. Some customers have Claude Enterprise (claude.ai) organizations and others have Claude Console organizations, and the product manager needs to know which toggles to hide for whom.

These administrative endpoints on Claude Platform are **Enterprise-only**:

- groups
- custom-role reads
- Claude Academy enrollments
- the Spend Limits API
- the Plugins API

Three more are Enterprise-only and **in beta**: the Claude Tag API, the project tag endpoints and the Claude Code Managed Settings API. All eight should be hidden from Console customers.

The IP allowlist endpoints are the exception: they are in beta and available to both Enterprise and Console organizations, so that toggle can appear for everyone. Enterprise customers authenticate to the Admin API with an Enterprise Admin API key created in claude.ai.